A pipeline engineer at a biotech company wants to slot a cell quality check into the middle of a longer analysis, skipping one step and reordering another. A fixed script won't do that, so the single-cell-rna-qc skill in Anthropic's Bio-Research plugin offers a modular approach built on `qc_core.py` and `qc_plotting.py`. It is intended for skipping or reordering steps, applying different thresholds to subsets, conditional logic such as filtering neurons differently from other cells, partial execution such as metrics and plots without filtering, integration into a larger pipeline, and criteria beyond what the command-line parameters support. To import the modules, she runs from the `scripts/` directory or adds `scripts/` to `sys.path`.

```python
import anndata as ad
from qc_core import calculate_qc_metrics, detect_outliers_mad, filter_cells
from qc_plotting import plot_qc_distributions  # Only if visualization needed

adata = ad.read_h5ad('input.h5ad')
calculate_qc_metrics(adata, inplace=True)
```